**Does the breakdown-diagnosis skill in Claude for Manufacturing use the machine's manual at all? Ours just sit on a shared drive.**

It does. The breakdown-diagnosis skill in Anthropic's Claude for Manufacturing plugin works from five evidence sources, listed in order of value, and the manufacturer's manual is the fifth, after free-text close-out notes, the sensor window, maintenance history and photos. The skill's evidence-sources reference describes a situation much like yours: the manual is a PDF sitting in a document library, it contains exactly what is needed, and it is never opened during a breakdown. What it holds is troubleshooting trees keyed to fault codes, tolerances, and specified procedures.